Before big on-sale dates, a concert ticketing company runs a job that sorts its Claude rate limits into buckets by kind. Since an SDK update, the job drops everything into its fallback bucket, "unknown", though each call succeeds.

The job reads `group_type` from Admin API rate limit responses. On API version `2026-10-21`, the default in newer SDK and `ant` CLI releases, that field is no longer returned, and no error says so. Its replacement is `group.type`: a `type` field inside `group`.

The change covers three responses: listing organization rate limits (`GET /v1/organizations/rate_limits`), listing workspace rate limits (`GET /v1/organizations/workspaces/{id}/rate_limits`), and setting a workspace's limits. The sorting code should read `group.type` in all three places. Requests need no edit, because the `group_type` query parameter is unchanged.